**Q: I counted nine tools starting with `get_` in the iubenda plugin for Claude, one of them `get_scan`. Did I get that right, and what are the others?**

Nine is the right count. In addition to `get_scan`, the plugin "iubenda: Privacy policy & cookie banner" has eight more retrieval tools:

- `get_site`
- `get_user`
- `get_pricing_package`
- `get_privacy_cookie_policy`
- `get_terms_conditions`
- `get_cookie_solution`
- `get_pcp_service`
- `get_site_pcp_service`

Take care with the last two, because `get_pcp_service` and `get_site_pcp_service` are separate tools with similar names. Of the nine, `get_scan` has a companion scan tool named `start_scan`.